A scheduled task makes week-ahead prep recurring in Claude Cowork. It is created by asking Claude or by opening Scheduled in the sidebar. This example request runs `/start`, the Productivity plugin's calendar-briefing skill:

```
Set up a scheduled task: run /start every Sunday at 5:00pm, create a Week-of-<next-monday> folder under Planning, and write the week-ahead doc and per-meeting agendas there.
```

The example task runs `/start` against Calendar, Slack, Gmail and Drive.